**Q: What JSON shapes come back from the two tools in the Rust MCP weather server?**

One tool returns an array and the other an object. In the Model Context Protocol weather example written with the Rust `rmcp` crate, `get_alerts` returns its structured content as an array of `Alert` items. Every `Alert` has five string fields: `event`, `area`, `severity`, `description` and `instructions`. A top-level array like this is allowed starting with MCP revision 2026-07-28.

`get_forecast` returns a single `Forecast` object, whose periods are ordered soonest first:

```rust
pub struct Forecast {
    latitude: f32,
    longitude: f32,
    periods: Vec<Period>,
}
```

Each `Period` carries `name`, `temperature`, `temperature_unit`, `wind_speed`, `wind_direction` and `detailed_forecast`.